Touching an outside system does not by itself decide how a scheduled run in Claude Managed Agents (beta) should start. The question is whether an artifact exists for the grader to score. A report, dataset or PR is such an artifact, and emailing or posting it afterward is no reason to drop `user.define_outcome`. An agent whose work is filing, escalating or closing tickets produces nothing to grade, so its deployment's `initial_events` starts with `user.message`.